Key creation rights on Claude Platform come from two levels of role. At the workspace level, the Workspace Limited Developer, Workspace Developer and Workspace Admin roles can create personal keys and legacy workspace keys in their workspace. The Claude Code workspace is an exception: Claude Code mints per-user keys there at sign-in, and keys can't be created in it manually from the Claude Console. At the organization level, the member's organization role determines whether they can create service account keys, keys for the default workspace, or keys scoped to the organization.